**Managing a tunnel and using it take different scopes**

A service that provisions an MCP tunnel and a service that sends Claude messages through it need different permissions on Claude Platform, where MCP tunnels are a research preview. For the Messages API call to the tunneled Model Context Protocol (MCP) server, issue the Workload Identity Federation token for the tunnel's own workspace, with either of two scopes: `workspace:inference` or `workspace:developer`. The setup scope can't stand in for them, because Messages API access isn't part of `workspace:manage_tunnels`.